**So far my Claude app only talks. What lets it actually do things?** *Two wishes: book appointments via our scheduling API, and operate a desktop design program.*

The Claude Messages API has a feature for each wish. The scheduling job calls for tool use, in which you give Claude tools to call external services and APIs from within the Messages API. The design program calls for the computer use tool, which controls desktop computer environments.

Choose by what sits on the other end. A service with an API points to tool use, while software on a desktop points to the computer use tool. Should a third wish involve webpages, the browser use tool lets Claude navigate, read and interact with them in a browser that you run.